**Keep computer awake for Claude Code**

**Keep computer awake for Claude Code** is a dropdown in the Claude desktop app, under **Settings > Code** or **Settings > Claude Code**. Setting it to **While Remote Control is on** keeps the computer from sleeping on its own. That's useful for Claude Code Projects (public beta), because a project thread running on your computer through Remote Control pauses whenever that computer is asleep.